**Worked example: captions and scheduling in a canva-creator campaign**

In Anthropic's Small Business plugin, the canva-creator skill has Claude draft social captions and then stage the posts in HubSpot. Examples from the skill's gotchas file show what can go wrong at each step and what Claude is told to do about it.

**Drafting the captions.** Suppose the brief for a candle business asks for a "warm, conversational" voice. Post 1 reads "Our handmade candles are the perfect summer gift 🌿", which fits. Post 10 reads "Elevate your ambiance with our artisanal fragrance collection.", which has turned corporate. The skill calls this caption voice drift. It tends to appear when 12–20 captions are written in one pass: the early ones follow the brief's voice markers, the later ones slide into generic marketing copy, and owners notice immediately.

Claude's instructions are to anchor on 2–3 voice markers from the brief before drafting, such as "casual, friendly, uses light humor", and to re-read the first draft caption before writing each new one. Should the owner flag a voice mismatch on any caption, Claude re-reads that caption and flags it as the recalibration point for the drafts that remain.

**Staging the posts.** The calendar was built on April 1st, but the owner approves it on May 15th. Staged without a check, the post for "April 30th 10:00 AM" returns a 400, because HubSpot, according to the gotchas file, rejects a post with a validation error when its `scheduledAt` value (the scheduled posting time) is in the past.

Before calling `POST /social/posts`, Claude is told to compare every `scheduledAt` against the current UTC time and raise any date that has gone by: "The post scheduled for April 30th has already passed. Should I skip it, or reschedule it to next week?"